**`input_tokens` and `output_tokens` on a dream**

In the `usage` object of a dream, `input_tokens` counts only the input tokens that weren't read from or written to the prompt cache. It is therefore not the dream's full input; cached input has its own fields. `output_tokens` counts the tokens that the model generated for the dream. Both belong to the Claude API's Dreams API (beta), in which a dream is an asynchronous job that writes a reorganized version of a memory store from past sessions.